Matching today's Claude Academy records with the ones stored after an earlier run calls for a value that survives changes. A Claude Enterprise organization that reads enrollments (members' records in Anthropic's courses on using Claude) through the Admin API can pair a changed record with its older version using `id`, a value like `acen_01HXYZABCDEFGH`, which the enrollment retains through updates. Java reads it with `id()`, while C# and Go name it `ID`.